Deleting `<database>_upgraded` is a database administrator's job in a Kubernetes deployment of self-hosted Claude Managed Agents. This database is left by a restore and holds what clients wrote between the backup and the restore. The administrator connects to the `postgres` database and runs:

```sql
DROP DATABASE <database>_upgraded;
```

There is no undo, so run the statement only when those records are no longer needed.